Which request was it, how did it end, and what came back? Those three questions apply to each result in a Claude API message batch, and the Claude PHP SDK answers them on a single object. The request's identity is `customID`, the outcome is `result->type`, and the response of a succeeded request is `result->message`. Such objects are what `resultsStream()` yields for a batch ID.

```php
$messages = [];
foreach ($client->messages->batches->resultsStream($batch->id) as $entry) {
    if ($entry->result->type === 'succeeded') {
        $messages[$entry->customID] = $entry->result->message;
    }
}
```